The head of automation at a wholesale distributor is tired of hearing that staff must nudge agents to fix the same errors again and again. He wants numbers from a company whose agents stopped repeating mistakes, and he wants to know whether the learning stayed controllable.

Rakuten's experience with memory in Claude Managed Agents speaks to both points. Its task-based long-running agents use memory to learn from every session and avoid repeating past mistakes, within workspace-scoped, observable boundaries. Rakuten reported that its agents "distill lessons from every session, delivering 97% fewer first-pass errors at 27% lower cost and 34% lower latency." On control, the company said: "because memory is workspace-scoped and observable, continuous learning stays under our control." These figures are Rakuten's own results. Anthropic published them when it released the memory feature in public beta.